Verifying an Anthropic MCP tunnel is done by calling the server from a Managed Agent or the Messages API, not by sending a request straight to the proxy. In this design the TLS session is carried inside a WebSocket stream, and the port that mcp-proxy listens on is plaintext WebSocket. A direct `curl https://<proxy>:8080` therefore fails with `wrong version number`, which the mcp-tunnels plugin describes as expected behavior.